`.mcp.json`, the project-root file that defines Model Context Protocol (MCP) servers for Claude Code, is read at startup. After you save it, start a new Claude Code session in the project. If Claude Code asks you to approve the servers, approve them. Then open the MCP panel and check that each server shows as connected:

```text
/mcp
```